Some teams at a logistics firm on Enterprise could hand Claude a stream of tasks and see threads start, while the support engineers couldn't. The firm's Owner, Tomás, didn't want to open every custom role and compare checkboxes by hand.

Projects, the public beta where Claude coordinates threads, needs six permissions in a custom role. The **Project coordinator** toggle at **Organization settings > Projects** (claude.ai/admin-settings/projects) flags a gap. When a custom role lacks any one of the six, the caption **On for some roles** appears beside that toggle. Tomás saw the caption and selected **Edit role access**, also beside the toggle, to add the missing permissions.